# Code review: an incomplete Excel Skill request in the Anthropic Python SDK

A teammate submitted this call, meant to have Claude build a spreadsheet with its Excel skill. The review compares it with the request in the Claude Cookbook notebook "Claude Skills for financial applications" (October 15, 2025).

```python
response = client.beta.messages.create(
    model="claude-sonnet-5-5",
    max_tokens=4096,
    container={"skills": ["xlsx"]},
    messages=[{"role": "user", "content": prompt}],
    betas=["skills-2025-10-02"],
)
```

**The skill entry has the wrong shape.** Placing skills in `container` under the key `skills` is right, but each one is a dict carrying `type`, `skill_id` and `version`, not a bare string. Excel is written as:

```python
container={"skills": [{"type": "anthropic", "skill_id": "xlsx", "version": "latest"}]},
```

**No tool is declared.** Every Skills request in the notebook includes the code execution tool next to the skills. Its type is `code_execution_20250825` and its name is `code_execution`:

```python
tools=[{"type": "code_execution_20250825", "name": "code_execution"}],
```

**Two betas are missing.** The `betas` parameter of `client.beta.messages.create` lists the beta features that a call uses. The notebook sends three names, one each for code execution, the Files API and Skills:

```python
betas=[
    "code-execution-2025-08-25",
    "files-api-2025-04-14",
    "skills-2025-10-02",
],
```

Watch the spelling when copying: the tool type uses underscores and the compact date `20250825`, while the beta name uses hyphens and `2025-08-25`.

**Token counts go unreported.** This last point is a suggestion. The response has a `usage` object, and the notebook prints its two counts after a request:

```python
print(response.usage.input_tokens, response.usage.output_tokens)
```

The first value counts input tokens and the second counts output tokens.